**Field guide: reading a dream resource in Claude Managed Agents**

A dream is an asynchronous job, in research preview on the Claude API, that rebuilds an agent's memory store from an existing store and past session transcripts. Five fields on the resource show where the job stands.

**`status`.** A freshly created dream waits in the queue as `pending`. It becomes `running` once the pipeline is processing, and it ends as `completed`, `failed` or `canceled`.

**`usage`.** These token counters update as work progresses while the dream is `running`.

**`session_id`** (Java `sessionId`, PHP `sessionID`, C# and Go `SessionID`). Once the dream is `running`, this field identifies the session that executes the pipeline. Streaming that session's events shows the dream's reads and writes live. At a terminal state the session is archived, not deleted, so its transcript can still be read.

**`archived_at`** (Java and PHP `archivedAt`, C# and Go `ArchivedAt`). Archiving fills in this field on a `completed`, `failed` or `canceled` dream without changing `status`. No unarchive operation exists. The output memory store is unaffected and is managed through the Memory Stores API.

**`error.type`.** This value names the failure. Three values concern limits: `timeout` means the pipeline ran past its runtime budget, `input_memory_store_too_large` means the input store is over the pipeline's size limit, and `memory_store_org_limit_exceeded` means the organization reached its memory-store cap while the pipeline was provisioning working storage. An unclassified pipeline failure is reported as `internal_error`. The documented list is non-exhaustive, so code that branches on this value needs a default case.